# Worked example: where the Claude API delivers OpenTelemetry spans

With OpenTelemetry export, the Claude API sends spans to a *destination*, a saved record of your observability platform's OTLP endpoint and its authentication. The four cases below assume that **Provider** is set to **Custom** in the Claude Console. If you pick a listed platform, the Console requests that platform's details, such as an API key, in place of the **OTLP endpoint URL**, **Request headers**, and **Traces endpoint URL**.

**Case 1: a base URL with a path prefix.** You enter `https://gateway.example.com/otlp` as the **OTLP endpoint URL**. Path prefixes are allowed. The API appends `/v1/traces`, so spans go to `https://gateway.example.com/otlp/v1/traces`. Leave that suffix off when you type the URL.

**Case 2: a different traces path.** The same gateway accepts traces at `/custom/traces`. Open **Advanced** in the **Traces** section and put the full address, `https://gateway.example.com/custom/traces`, in the optional **Traces endpoint URL**. The API now uses this URL instead of the base URL plus `/v1/traces`.

**Case 3: traces on a second host.** Your base URL is on `gateway.example.com`, and you want traces sent to `traces.example.com`. A **Traces endpoint URL** can't express this, because its host must match the host of the **OTLP endpoint URL**.

**Case 4: a Collector known by IP address and default port.** Two things need to change. The **OTLP endpoint URL** needs a hostname, so an IP address won't do. The endpoint must also accept protobuf-encoded OTLP/HTTP at an HTTPS URL on port 443, while an OpenTelemetry Collector's OTLP/HTTP receiver defaults to port 4318. Reconfigure the receiver for HTTPS on 443, or front it with a load balancer or reverse proxy.